A picture-book author can recite the definitions from an AI skills video, but she can't spot the ideas in an actual project. She learns best from watching someone else work.

Part I of the exercises in "The 4D Framework," a lesson in Claude Academy's AI Fluency for Creative Work course, is built around a worked creative project. It is called "The Loops in Motion." She steps through six moments with Maya, who is developing a mini-comic, and names the competency each moment shows: Delegation, Description, Discernment, or Diligence. Afterward she sees how the inner and outer loops nest. The inner loop is Description and Discernment, running inside the work; the outer loop is Delegation and Diligence, running around it. She finishes by looking for the same loops in a collaboration of her own.